**Pre-launch checklist for a Ruby script that starts a Claude Managed Agents session**

Check these four items before the first real run. They assume the Ruby SDK, an agent (the stored model, prompt and tools) made with `client.beta.agents.create`, and an environment that already exists.

**1. The permission policy sits in `default_config`.** In the agent's `tools`, the entry of type `agent_toolset_20260401` carries `default_config: {permission_policy: {type: "auto"}}`. Under `auto` a tool call can pause for approval, so confirm that an event loop exists to answer it and that it answers `deny` on unattended runs.

**2. Both web tools are listed in `configs`.** The same entry holds `{name: "web_fetch", enabled: false}` and `{name: "web_search", enabled: false}`. A value of true needs a job description that calls for the web. General-purpose and open-ended jobs keep both off.

**3. The session points at existing objects by ID.** Neither the agent nor the environment is redefined in this call:

```ruby
session = client.beta.sessions.create(
  agent: {type: "agent", id: agent.id, version: agent.version},
  environment_id: environment.id,
  async_tools: {type: "enabled"},
  title: "Quickstart session"
)
```

**4. The stream opens before the message goes out.** Read the script from top to bottom and look for this order:

```ruby
stream = client.beta.sessions.events.stream_events(session.id)

client.beta.sessions.events.send_(
  session.id,
  events: [{
    type: "user.message",
    content: [{type: "text", text: "Summarize the repo README"}]
  }]
)
```

Anything the session emits before the stream is open never arrives on that stream, so a script that sends first risks an incomplete view of the run.